On the whiteboard for a crop-advisory chatbot, every box is labeled with the cloud account it lives in. The lead developer would like the workspace data from Claude to sit in the company's account too, and he has started sketching a homemade relay that copies traffic into a bucket.

Customer-owned storage addresses this goal directly. It belongs to Enterprise Frontier Safeguards (EFS), which is in beta, and it keeps a workspace's data in a bucket in your own cloud account instead of in Anthropic-managed storage. Two bucket types are available: Amazon S3 and Google Cloud Storage. The developer creates the bucket and an encryption key in his own account. He then gives Anthropic access, through roles on Amazon S3 or through custom roles and grants to Anthropic's accounts on Google Cloud Storage. Anthropic adds no charge, but the cloud provider bills for the usage.